Silencing the missing-approval configuration error in TypeScript can leave you with a browser agent that does nothing. In the beta browser toolset of Anthropic's TypeScript SDK, enabling `file_upload` or `javascript_exec` without an approval callable normally makes construction fail. One value skips that failure, but at a cost: each call Claude makes is refused, whichever member (browser action) it targets, gated or not. To get a working agent, pass a real callable that returns `true` or `false`. The value that builds but blocks everything is `confirm: null`.